# Design note: where to put web settings in a multiagent research session

**Context.** We run a multiagent session on Claude Managed Agents (beta, header `managed-agents-2026-04-01`). The session's agent calls research agents listed in the `predefined_agents` list of `subagents`, and these use `web_search` and `web_fetch`.

**Domain lists that may change go on the session's agent.** A listed agent is bound at once by its own `allowed_domains` and `blocked_domains`, by those of any agent that called it, and by the current lists of the session's agent. When we update the session's tools, all threads apply the new lists starting with their next turn. That update leaves a listed agent's own lists untouched: they remain what its definition specified at session creation. Restrictions that we expect to adjust during a session therefore belong at the session level, and listed agents hold only stable ones.

**Content caps and location are defaults with overrides.** `max_content_tokens` limits the fetched page content included in the context, and `user_location` localizes search results. These values are never combined. A thread prefers its own configured value, falls back to the value from the agent that called it, and finally uses the session agent's current configuration. If the session's agent sets `max_content_tokens` to 5000 and a listed agent sets 20000, that listed agent's thread uses 20000. The session-level number is a fallback and does not act as a ceiling, unlike the session-level allow list.

**Grading gets no web access.** Should we adopt outcome-driven sessions, the grader runs with neither `web_search` nor `web_fetch`, whatever the domain settings say. We will not add domains for the grader's benefit, and we will not plan on it opening web pages to check results.